An automation engineer generates long prompts with a script, and one of them references 140 resources from MCP servers using `@`. His log backend shows exactly 100 entries for that prompt, and he worries that the last 40 were dropped before Claude saw them.

They were not dropped. In Claude Code's OpenTelemetry export, the `claude_code.at_mention` event has a cap: each time Claude Code reads a prompt, it logs at most 100 events whose `mention_type` is `"mcp_resource"` and at most 100 whose `mention_type` is `"agent"`. The two limits are separate, 100 for each type. Mentions beyond either limit still resolve normally and simply emit no event. A count of exactly 100 for one of those types in a single prompt read may therefore mean the cap was reached, and the true number could be higher.